The type checker passed on his machine, yet the automated build of his pull request failed. A contributor to the Anthropic SDK for Ruby had edited a method signature that one of the sample scripts uses, and had checked it with `bundle exec srb tc`.

CLAUDE.md in anthropics/anthropic-sdk-ruby describes this "green locally, red in CI" case. Lint has three parts: rubocop, `steep check` for the RBS signatures, and Sorbet. The Sorbet step is this command:

```
srb typecheck --dir examples
```

CI therefore type-checks the examples on top of `rbi/`, the directory of Sorbet signatures. A bare `bundle exec srb tc` never looks at `examples/`, so his local run could not see an error there. The guide says to use the `--dir examples` form after touching examples or any signature they use.